A computer science teacher wants to show her class how one app can split its jobs between two AI models, and she needs an example that lists which tasks went where.

Cove, a visual AI workspace where content appears as cards, gives a clear division. Claude 3.5 Sonnet interpreted user input and determined how to respond, edited and manipulated items in the workspace, and generated new content. When a user started a new project, for example, it analyzed the request and determined the initial cards, content and other visual elements needed. Claude 3 Haiku provided contextual suggestions as users worked and generated low-latency (quick) responses for dynamic interface updates. As a user edited a table, Haiku might suggest adding relevant columns or expanding certain points. Sonnet covered much of the core reasoning, while Haiku covered interactions where speed and cost are key.